**The service that calls Claude is under a code freeze, yet my manager wants traces of its model calls and tool runs. Am I stuck until the freeze lifts?**

You can get traces without editing the service. The Claude API has an OpenTelemetry export that can emit a span for each model request and each tool use that the API runs, covering Messages API requests and Managed Agents sessions. An admin turns it on by adding a destination, a configuration that holds your observability platform's OTLP endpoint and how to authenticate with it.

The traces go to the third-party observability platform that your organization picks. Once they are delivered, that service holds the data outside Anthropic, under its own retention and access controls.